**Code review question. A teammate's PR notes for our brand-new Claude feature say "key created with Linked account = Not linked." Should I flag that?**

Flag it. Choosing **Not linked** under **Linked account** in the Claude Console produces a legacy workspace key, and that kind of Developer API key shouldn't be used for new integrations.

**Linked account** sets who the key acts as, and it has two other choices. Your teammate can pick their own name, marked **(you)**, to get a personal key. A service account gives a service account key, though only an organization admin can pick one. Ask for a fresh key of one of those types before the feature ships.